Amara, an account manager at a design agency, wants to show a project timeline to one teammate and to an outside client. She built it in Claude Cowork in April 2026, and she is hunting for a public link and a field where she can type her teammate's name.

Neither exists for this timeline. It is a live artifact, an artifact made in Cowork before August 19, 2026, and sharing a live artifact stays within the organization. There are no external or public links, so the client can't be given one. There is also no per-person recipient selection: anyone in her organization who has the link can open the artifact. Amara can send the link to her teammate, keeping in mind that any other colleague who receives it can open the timeline too.